**The two `defaultHeaders` entries for an `X-Api-Key` proxy (TypeScript)**

`"X-Api-Key": apiKey` and `Authorization: null` belong together in `defaultHeaders` when the Anthropic TypeScript SDK v1 (Claude API version `2026-10-21`) talks to a proxy that reads `X-Api-Key`. The first supplies the header, and the second keeps the key from also leaving as a bearer token.

```typescript
const client = new Anthropic({
  apiKey,
  defaultHeaders: { "X-Api-Key": apiKey, Authorization: null }
});
```

The environment work poller and worker omit both default headers from their own requests, because each is given its own key.